**Q: Setting up Claude Code's self-hosted Agent Proxy. I've seen a 403 with "not enabled for this organization", and in a session, "Proxy refused to open a tunnel: 403". Can I fix these myself?**

For a 403 that says something is "not enabled for this organization", contact your Anthropic account team about the organization that the key belongs to.

`Proxy refused to open a tunnel: 403` in a session needs a check first. One cause is that Anthropic refuses the proxy for your organization. Run the diagnostic command:

```
claude self-hosted-agent-proxy doctor
```

Read its `API:` line. If the line passes, contact your account team. If it fails, apply the fix for its message, such as replacing a wrong or revoked Agent Proxy key.